The maintainer of an open-source command-line tool that summarizes documents is filling in a comparison table for its README. The tool sends a PDF to Claude in one of two modes: packed into the request, or uploaded first and referenced by ID. The row labeled "data handling" is still blank.

Claude's PDF support is eligible for two arrangements, and each carries its own condition. Zero data retention is one, with restrictions that apply to Covered Models. HIPAA readiness is the other, and its eligibility reaches only PDFs sent inline through the Messages API. A PDF that goes through the Files API, which is the upload-first route that returns a `file_id`, is not covered by HIPAA eligibility.

The two columns therefore differ. The inline mode can be marked HIPAA eligible, and the upload-first mode cannot. The note on zero data retention should mention the Covered Models restrictions.